**Reading, patching and deleting Zoom Scheduler events**

Fetching one attendee of a scheduled event takes GET `/scheduler/events/{eventId}/attendees/{attendeeId}` (operation ID `get_scheduled_event_attendee`). The event itself sits at `/scheduler/events/{eventId}`, where GET, PATCH and DELETE map to `get_scheduled_events`, `patch_scheduled_events` and `delete_scheduled_events`. A list comes from GET `/scheduler/events` (`list_scheduled_events`). No POST appears among them in the Zoom plugin's inventory. These five make up the scheduled events tag of the Zoom Scheduler API.